Successful parsing of a streamed tool input says little about its shape. When Claude's tool input streams eagerly (`eager_input_streaming: true`), the TypeScript SDK parses it once the block closes, and its tolerant parser can let through input with absent or mistyped fields. A second step has to stop such input before the tool's `run` function sees it. In the beta tool runner, that step is the Zod schema check performed for tools defined with `betaZodTool`. Tools defined with `betaTool()` lack this check and must validate in `run`.